**SEO by Markifact only reads Google's search reports, right?**

No, Bing is covered as well. According to its listing in the Claude marketplace, the SEO by Markifact plugin pulls reports from two places: Google Search Console and Bing Webmaster. The part that retrieves them is what the listing calls Markifact's SEO MCP. Pulling these reports is one of several jobs that the listing assigns to the MCP, and the plugin's stated purpose is to track rankings, traffic and indexing in Claude.